An Anthropic SDK client that names no profile may start running under different credentials after an `ant` CLI sign-in. The cause is that signing in with `--profile` turns that profile into the active profile, which unnamed SDK clients and `ant` commands fall back on. The exception is when `ANTHROPIC_API_KEY` is set. Note the name of the previously active profile in the sign-in output, then pass it to `ant profile activate` to switch back.